**I believe every SKILL.md has to declare a version number in its header. Is that so?**

It is not. According to the example-skill template in Anthropic's claude-plugins-official repository, `version` is optional. The template lists four frontmatter fields (the YAML header at the top of SKILL.md) for Claude Code plugin skills. Two are required: `name`, the skill identifier, and `description`, the trigger conditions that describe when Claude should use the skill. Two are optional: `version`, a semantic version number, and `license`, which holds license information or a reference to it. The example-plugin README shows a model-invoked skill header that includes the optional version:

```yaml
---
name: skill-name
description: Trigger conditions for this skill
version: 1.0.0
---
```